# Replacing a hand-written browsing loop

A job-listing aggregator has a `while` loop that asks Claude for the next browser action, runs it, appends the result and repeats. The developer wants less code to maintain and reliable cleanup.

The tool runner in the Anthropic Python and TypeScript SDKs runs that agentic loop, and it accepts the beta browser toolset. Put the toolset instance in `tools` on `client.beta.messages.tool_runner` (TypeScript: `client.beta.messages.toolRunner`). Below, `MyBrowser` is your `BetaAbstractBrowserToolset20260801` subclass and `backend` is your browser wrapper. A Python `with` block manages the toolset's lifetime.

```python
with MyBrowser(backend, url_policy=url_policy) as browser:
    runner = client.beta.messages.tool_runner(
        model="claude-opus-5-6",
        max_tokens=1024,
        tools=[browser],
        messages=[{"role": "user", "content": "Open example.com"}],
        stream=True,
        run_tools_eagerly=True,
    )
    for stream in runner:
        print(stream.get_final_message())
```

`url_policy` is your function that refuses unwanted addresses. In TypeScript, create the browser, run the runner inside `try`, and call `await browser.close()` in the `finally` block.